**Q: I've gone through every tmux setting and version on my side, and a Claude Code mod that someone else wrote still gives me dimmed text instead of its image. Is there anything left?**

One requirement belongs to the mod itself. Inside tmux, an `Image` element draws only when the mod passes the picture as `png` or `rgba` bytes. If it supplies a `file` path, you get the `alt` text however well tmux is configured.

So once the other requirements hold, such as Claude Code v2.1.310 or later, tmux 3.3 or later, a supported terminal, and the `focus-events` and `allow-passthrough` options, ask the mod's author to check how the picture is passed. Rule out the other `alt` text cases too, such as running in a background session.